Four of six base-rule routes in the openshell-policy reference for Claude Managed Agents are pinned to a single session. The pinning matters because the agent's shell is a child of the worker and runs as the worker's user, so it can use those routes and read its own session token. The remaining two routes carry a weaker pin, to the environment only, which leaves the API's check of the session token as the limit instead of the policy. They are the work item routes:

```
work/*/heartbeat
work/*/stop
```